A multiplayer game studio wants to check public chat for threats and scams. The producer assumes that sending every line to a language model would be unaffordable at their scale and asks for a reference figure before approving any work.

Anthropic publishes an estimate for content moderation with Claude Haiku 5.5, based on a social media platform with 1 billion posts per month at 100 characters each. The total is $3,610 USD per month. In the arithmetic, MTok means one million tokens:

- Input: 28,600 MTok at $0.10/MTok costs $2,860.
- Output: 1,500 MTok at $0.50/MTok costs $750.

The output figure assumes that 3% of messages are flagged, with 50 output tokens each. Input accounts for most of the Claude Haiku 5.5 total. The studio can rerun the same multiplication with its own chat volume and message length, keeping in mind that actual costs might differ from the estimate.